A revenue operations lead at a software firm was caught out when a key sales figure went wrong and nobody noticed for days. He wants automatic checks in place and asks whether they can be set up through Claude.

Creating monitors is one of the capabilities that the Claude marketplace listing names for the Monte Carlo MCP server. The server has four monitor-creation tools, and their names point to four kinds of monitor:

- createValidationMonitorMac, for validation monitors
- createMetricMonitorMac, for metric monitors
- createComparisonMonitorMac, for comparison monitors
- createCustomSqlMonitorMac, for custom SQL monitors

Alongside these, the tool list has getMonitors and getAudiences, named for retrieving monitors and audiences. His team, which uses Monte Carlo for data & AI observability, adds the server through the "Add to Claude" link at claude.com/marketplace/plugins/monte-carlo.